# How Claude Code builds a worktree, and what you can change

A git worktree is a second working directory that has its own files and branch but shares history and remote with the main checkout. Claude Code uses worktrees to keep parallel sessions from editing the same files. Left at its defaults, it makes three choices: the directory goes under `.claude/worktrees/`, the branch starts from the repository's default branch, and only tracked files are checked out.

## The starting commit

The setting `worktree.baseRef` decides the base and takes one of two values. With `"fresh"`, the default, the worktree branches from the default branch on the remote, usually `main`, and begins as a clean tree that matches the remote. With `"head"`, it branches from your local `HEAD` and includes commits you haven't pushed. Inside a worktree, `"head"` means that worktree's own `HEAD`.

A pull request or merge request can also be the starting point. Give the `--worktree` flag a number prefixed with `#`, a GitHub pull request URL, or a GitLab merge request URL. Claude Code fetches the change's head commit from `origin` and places the worktree at `.claude/worktrees/pr-<number>`.

## The files

Untracked files such as `.env` and `.env.local` don't exist in a fresh checkout. A `.worktreeinclude` file in the project root, written in `.gitignore` syntax, names the ones to copy at creation time. A file is copied only if it matches a pattern and is also gitignored, so tracked files are never duplicated.

`.worktreeinclude` covers every worktree Claude Code creates with git: those from `--worktree`, those for subagents, and parallel sessions in the desktop app. A `WorktreeCreate` hook replaces the git logic, so with one configured, the hook script has to do the copying.